**The streaming Messages API for long requests (Anthropic Python SDK)**

The streaming Messages API is the option to consider for longer-running Claude API requests made with the Anthropic Python SDK. Avoid setting a large `max_tokens` value on a request that doesn't stream. The reason lies in the network: some networks might drop a connection that stays idle for a certain period, and the request can then fail or time out with no response from Anthropic.